**Comparing three memory skills in CoSens: document, remember and recall**

Four skills come with the CoSens plugin for Claude: document, recall, remember and workflow. Three of them, document, remember and recall, move information between Claude and cosens. They differ in direction, in the kind of material they handle and in the conditions attached.

| | document | remember | recall |
|---|---|---|---|
| Direction | Into cosens | Into cosens | Out of cosens |
| Material | Long files and documents | Preferences, decisions, conventions, summaries | Project, user and decision context |
| Condition | Authorized | Short and confirmed-durable | Durable, fetched before substantial work |

Both skills that write to cosens have a tool named for them. The document skill directs Claude to use `document_upload`, and the stated purpose is that the uploaded material becomes searchable memory. The remember skill has Claude call `memory_write` instead.

Length is the clearest dividing line between those two. A long file belongs with document, while a brief note of a decision or a convention belongs with remember. Each also carries its own qualifier: files sent through document must be authorized, and items saved through remember must be confirmed as durable.

The recall skill works in the opposite direction and is the one of the three with a timing instruction. It tells Claude to retrieve durable context about the project, the user and decisions from cosens before beginning substantial work.